Say you want every agent in a Claude Managed Agents (beta) multiagent session to spend no more than $5 in total. One shared cap covers all of the session's threads, with each thread's cost priced at its own served model, and the threads pause independently when the cap is reached. This cap is the session budget. Because it is expressed in cents, $5 is written "500".